Amara is writing an export job for a research lab and hopes to fetch about 450 agent sessions in one call by asking for a page of 500. That is more than the API allows. On `GET /anthropic/v1/sessions`, the beta List Sessions endpoint for Claude Managed Agents on Amazon Bedrock, the `limit` query parameter sets the maximum number of results per page. Its default is 100, and its maximum is also 100, so leaving it out already gives the largest page size. Her export has to read several pages, passing each response's `next_page` cursor back as `page`.

The parameter is useful in the other direction. For a small preview panel, she can lower it:

```
GET /anthropic/v1/sessions?limit=10
```